**Q: I inherited a repo with dozens of prompt files and have to get them ready for `claude-opus-5-6`. Can a tool take the first pass without changing things behind my back?**

Claude Code can do the update through its `/claude-api` command. Give it the model ID and the URL of the Claude Opus 5.6 prompting guide:

```text
/claude-api update my prompts for claude-opus-5-6 using https://platform.claude.com/docs/en/build-with-claude/prompt-engineering/prompting-claude-opus-5-6. Only fix behavior that I confirm.
```

The last sentence speaks to your worry, since it tells Claude Code to fix only the behavior you confirm. That fits the general advice for this upgrade: keep prompts that run on Claude Opus 5.5, and change them only where a behavior described in the guide shows up.